Each tool returned by an MCP (Model Context Protocol) server has to be paired with the live session before a Python worker in a Claude Managed Agents (beta) self-hosted sandbox can run it. The pairing looks like this, with the helper imported from `anthropic.lib.tools.mcp`:

```python
mcp_tools = [async_mcp_tool(tool, mcp_session) for tool in listed.tools]
```

Those tools are then registered next to the built-in ones by passing `tools=lambda env: [*beta_agent_toolset_20260401(env), *mcp_tools]` to `EnvironmentWorker`. The built-in toolset function, `beta_agent_toolset_20260401`, comes from `anthropic.lib.tools.agent_toolset`.